**Q: How do inventory rules get set up when a Tres Finance org calculates cost basis per asset?**

That is by_asset mode in the tres-erp-rule-suggestions skill of the TRES Finance plugin for Claude Code, the skill that guides users through creating ERP accounting rules for crypto organizations. Inventory rules in this mode use `asset_class` as the primary condition, and they need no wallet conditions. Each significant asset class gets one rule of its own:

`asset_class=Ether → inventory_account=<ETH account>`

Low-volume assets don't need a dedicated rule. They fall back to the DEFAULT rule, the catch-all layer, which sets `inventory_account=<generic account>`. The result is a list of per-asset rules for the significant holdings plus one generic fallback for everything smaller.